**Decision guide: where could a security team use Claude Mythos 5 as of August 21, 2026?**

This guide follows what Anthropic announced on August 21, 2026 about Claude Mythos 5, a Claude model, and the places where security teams could or would be able to use it.

**Is the team on a Claude Enterprise plan and willing to use beta software?** If so, the route that was open on the day of the announcement was Claude Security, Anthropic's own product. Anthropic said that security teams on Claude Enterprise plans could now use Mythos 5 there, in public beta.

**Is the team on a different plan?** The availability that Anthropic announced that day was worded for Claude Enterprise plans, and the changelog entry listed Enterprise as its account type.

**Does the team prefer to stay in a cyber defense tool from one of Anthropic's partners?** That route was announced but not yet described as live. Anthropic said Mythos 5 was coming soon to partners' cyber defense tools, with the stated aim of letting teams work where they already do. The changelog entry did not name the partners or give a date.

**Is the team following Anthropic's Cyber Verification Program?** The announcement mentioned that program as well. Anthropic said it was "sharing plans to expand our Cyber Verification Program." The wording refers to plans, so a team should read it as an intention that Anthropic stated on August 21, 2026, and not as an expansion that had already taken place.